**Q: New to threads here. A child thread was the one waiting for the user's consent. Which stream has the answer, and how do I tell which thread it was for?**

Look in the primary thread's stream. In Claude Managed Agents on Amazon Bedrock (beta), the `user.mcp_elicitation_response` event, which answers an MCP server's `agent.mcp_elicitation` request, is in that stream. Its `session_thread_id` field holds the id of the child thread that waited.

The field is null when the primary thread made the tool call. There is a second way to get null: in the response to your send-events request, `session_thread_id` can be null for an answer that the service did not apply. A null there doesn't always point to the primary thread. The event list holds only the answer that the service applied.